**`resource.mimeType` as a parsing hint**

`resource.mimeType` is the MIME type that accompanies a resource returned by a Model Context Protocol (MCP) server. Resources can return different types of content, so an MCP client should treat this value as its hint for choosing the correct parsing strategy. In a Python client, the value `"application/json"` signals that the resource's text should be parsed as JSON.

```python
if resource.mimeType == "application/json":
    return json.loads(resource.text)
```